**Our team wrote its own Ruby HTTP wrapper around the Claude API years ago, and replacing it isn't on the roadmap. Can the API's spans still be tied to the OpenTelemetry traces that we produce?**

Yes. Keep the wrapper and have it pass along the trace context, the information that identifies the span currently active in your code. Inject that context into the request headers before the request goes out:

```ruby
OpenTelemetry::Trace::Propagation::TraceContext.text_map_propagator.inject(headers)
```

In this line, `headers` stands for the headers of the request that you are about to send to the Claude API. The approach is meant for code that runs without the Anthropic Ruby SDK, whether over raw HTTP or through another client. With the SDK, you would call it from inside one of your own spans instead.